**I'm new to this. What files should I expect back from the canvas-design skill?**

Expect two. At the end of the canvas creation step, Anthropic's canvas-design skill has Claude output the final artwork as a single downloadable file, either .pdf or .png. Alongside it comes the design philosophy that was used, saved as a .md file. That philosophy is the 4-6 paragraph statement of an aesthetic worldview that Claude writes before starting the canvas. You therefore receive both the finished piece and the written document that guided it.